What executives said on the latest earnings call is meant to back up the argument of an earnings preview, not to stand apart from it. For that reason the key quotes get no heading of their own; they appear inside the thesis text, integrated naturally next to the points they support and set as indented blockquotes. This handling of management quotes is what the earnings-preview-single skill, from the S&P Global partner plugin, directs Claude to follow.